**Q: Whenever I ask an AI about my experiments, the replies could apply to any lab on earth. And I'm tired of re-explaining my project every time. What am I missing?**

Most likely context. According to AI Fluency for Scientists, a beta course on Claude Academy, AIs tend to give generic answers unless they have context about your work. The part titled "Give AI the context and goals it needs" shows what an AI needs to know to be helpful and how to make that context persist between sessions, which addresses the re-explaining. By the end of it you should have an AI that already knows your research, your methods and your goals, plus five experiments to try with it.